Rafael built a reviewer for Claude Code that was only supposed to look at code. He then let it keep notes between conversations, and a week later found that it had modified a source file.

The cause is the custom subagent's `memory` field, which gives it a persistent directory. When memory is enabled, Claude Code adds Read, Write and Edit to the subagent's tools, even if the `tools` list didn't name them. Those tools aren't confined to the memory directory and work outside it too.

To remove one of them, list it in `disallowedTools`:

```yaml
---
name: code-reviewer
description: Reviews code for quality and best practices
memory: project
disallowedTools: Edit
---
```

This takes away Edit only. Write remains available, also outside the memory directory, unless Rafael lists it as well.